**Q: I always assumed Claude could only talk back in text and couldn't touch my machine. Is that true in Claude Cowork too?**

That assumption doesn't hold for Claude Cowork. In Cowork, you can let Claude use your computer, so its role can go beyond replying in text. Cowork is Anthropic's product for collaborating with Claude on shared workspaces and long-running tasks, and letting Claude use your computer is one of the things you can do there. The Claude Help Center also offers guidance on using Claude Cowork safely, alongside its guidance on this feature.